**Porting note: moving Claude Tag API code between SDK languages**

A Claude Enterprise team has a Python tool for the beta Claude Tag API, which manages Claude Tag in Slack, and wants versions in other languages. Names change during a port, while meanings stay fixed.

*The namespace.* Python starts from `client.beta.organization.claude_tag`. TypeScript uses camel case for the last part: `client.beta.organization.claudeTag`. Go and C# capitalize each segment, giving `client.Beta.Organization.ClaudeTag`. Java and Rust chain method calls, as `client.beta().organization().claudeTag()` and `client.beta().organization().claude_tag()` respectively. PHP writes `$client->beta->organization->claudeTag`.

*The two ID fields.* Watch the case of the final letters:

| API name | Java | PHP | C# and Go |
| --- | --- | --- | --- |
| `slack_channel_id` | `slackChannelId` | `slackChannelID` | `SlackChannelID` |
| `slack_workspace_id` | `slackWorkspaceId` | `slackWorkspaceID` | `SlackWorkspaceID` |

*What those fields hold.* Whatever the spelling, position determines content. A query parameter with either name takes the ID that Slack assigned. The same name inside a request body or a response carries the `id` that the Claude Tag API assigned. To find Slack's value in a body or response, look under `slack`, at `slack.channel_id` or `slack.workspace_id`. A port that copies `SlackChannelID` from a Go response into a query parameter of the same name therefore passes the wrong kind of ID.

*Reading results with a write-only key.* The team's tool runs with a key whose only scope is `write:claude_tag`. That scope permits changes but not reads, so a ported version can't add a `GET` call to confirm its work. It doesn't need one to see the result: the changed resource comes back in the response to the change, including for a key limited to that single scope.